The prerequisites for customer-owned storage on Amazon S3, in the Enterprise Frontier Safeguards (EFS) beta, number four. You need an Organization Admin in the Claude Console, who gets the setup file and connects the bucket. Your organization needs access to EFS, which the Console's Programs page shows with a **Configure** button. A cloud account must be available for the bucket. Finally, no automation may delete the bucket, its key, or the roles, because the bucket stops working if one of them is deleted.